Should a fourth rewrite of "always search the catalog before answering" be the next experiment? A developer building a public-library assistant on the Claude API has tried three phrasings, and the eval score has barely moved.

In eval hill-climbing, where each round changes the app and reruns a fixed eval, the system prompt sentence is only one lever, meaning one thing that can be changed. The analyzer, a fresh subagent that reads training transcripts and proposes the round's change, is free to suggest a different lever entirely, such as a tool description or an API parameter. For the library assistant, that could be rewriting the description of the catalog-search tool so that it says when the tool applies. Such a round explores where the headroom is, and that exploration can be worth its cost, especially early in the loop.